A platform engineer, Lena, is sketching a home-made relay so she can send instructions to Claude Code on her workstation from a browser elsewhere. She is stuck on how to encrypt the traffic and how long its access token should live.

Claude Code Remote Control already provides this link between claude.ai/code or the Claude mobile app and a session on her machine. Messages on the connection travel through the Anthropic API over TLS, the same transport security as any Claude Code session. The connection uses multiple short-lived credentials, each scoped to a single purpose and each expiring independently.

She can start a server with `claude remote-control`, or run `/remote-control` in a session. It is available on Pro, Max, Ultra, Team, and Enterprise plans, without API key support. On Team and Enterprise, an Owner must first enable the Remote Control toggle in Claude Code admin settings.